A family tree site's developer sketches four separate session fields for connector sign-up and then asks what happens when a genealogist starts connecting from Claude in two tabs at once.

Signing in with Claude, in beta, involves two requests: Claude's request to the site's authorization server, and the server's own sign-in request to `auth.claude.com`. One new random value links them:

1. Validate Claude's request and save it, with the current time, in the browser session under the value.
2. Carry the value in the site's pages, so that two open tabs don't mix.
3. Send the value as the `state` of the sign-in request.
4. Store the `nonce` and code verifier under the value.
5. When the person returns, find Claude's request by the returned `state`.

Each saved request gets a new value of its own.